**On the second turn of a Claude message thread, I still resend my system prompt and tools and reuse the first response's ID forever, right?**

Neither is right. In a message thread (the beta Messages API feature that stores a conversation briefly on the server), a continue request omits `system` and `tools`, because the thread retains the values from the create request. Send only messages added since the previous response. In Python:

```python
client = anthropic.Anthropic()

first = client.beta.messages.create(
    model="claude-opus-5-6",
    max_tokens=1024,
    system="You are a travel assistant.",
    messages=[{"role": "user", "content": "Help me plan a trip to Lisbon."}],
    thread={"type": "create"},
    betas=["message-threads-2026-08-12"],
)

second = client.beta.messages.create(
    model="claude-opus-5-6",
    max_tokens=1024,
    messages=[{"role": "user", "content": "What about day trips?"}],
    thread={"type": "continue", "previous_message_id": first.id},
    betas=["message-threads-2026-08-12"],
)
```

The `previous_message_id` moves forward each turn: turn three points at `second.id`, and every later turn points at the newest response.